A product on Claude Platform that expects, say, 1,500 tenants and isolates each tenant's custom Agent Skills in a separate workspace will need to talk to its account team. One workspace per tenant is the recommended design, since workspaces form the isolation boundary for uploaded Skills, and 1,500 exceeds what an organization gets out of the box. The default workspace limit is up to 1,000 workspaces for each organization.